**What executes tool calls once Anthropic's container is gone?**

In Claude Managed Agents (beta), Claude runs on Anthropic's side and determines the next tool call even when the sandbox is self-hosted. Something on your infrastructure still has to perform bash and file calls and return the results. After you leave a cloud environment, you add and run that component, which is named the worker. Developers using Claude Models on Google Cloud (Anthropic managed) have an extra step: they author the worker themselves, because running a prebuilt one doesn't apply on that platform.